**Choosing a parallel feature by need, beyond agent view**

Claude Code's agent view, a research preview, runs sessions on your machine, and other needs point to other features. For sessions that run in a managed cloud environment rather than locally, use Claude Code in the cloud. To have Claude coordinate parallel cloud sessions from a single conversation and flag the ones that need you, use Projects. Coordinating several sessions that message one another is the job of agent teams. If the sessions you run should hand findings to each other, the feature is cross-session messaging.